**Cost endpoint fields by payer under Linked billing**

The cost endpoint of the Usage and Cost Analytics API returns `amount` and `list_amount`, whose values depend on who paid for a request under Linked billing (Claude Platform OAuth, a Beta Service that can change):

| Payer | `amount` | `list_amount` |
| --- | --- | --- |
| You | The request's cost | The request's list price |
| Your customer | 0 | The request's list price |

`amount` uses the same measure as **Your spend** on the User profiles page of the Claude Console, which is your own cost for a profile's requests.